A wrist injury has Marcus, a product manager, working without a mouse this month. While reviewing a prototype in Claude Design, he wants one key that jumps from the canvas to the settings and back.

That key is F6. It moves focus, the place where key presses land, to the editor's next area, and Shift+F6 moves it to the previous one. The areas are the top bar, the canvas, and the properties panel. When something is selected and the properties panel is closed, F6 also stops at the toolbar floating over the selection. Cmd+F6 on Mac, or Ctrl+F6 on Windows, works in place of F6, with or without Shift.

If Marcus is editing text, he should press Escape or Tab to end the edit first. F6 moves him out of a text edit without ending it.